A developer on a podcast show-notes generator signs in through the browser and deletes her old key from the shell. Her Python app still reaches Claude, but an older helper script that looks up the key variable itself has stopped working.

This follows from how the login of the Anthropic CLI (`ant`) works. `ant auth login` stores an OAuth profile on disk, and later `ant` commands and SDK calls pick up that profile automatically. A bare client with no arguments therefore authenticates after login:

```python
client = Anthropic()
```

The helper script behaves differently because it reads `ANTHROPIC_API_KEY` directly, and the stored profile does not reach code written that way. She has two ways forward: move the script onto a bare SDK client so that it finds the profile, or set `ANTHROPIC_API_KEY` in the environment for that script.